An API key for the Claude API is a secret that you create and then send with each request. Keys come in two kinds, each named for its main job. The Developer API key works with the APIs that call Claude, including Messages, Files, and Managed Agents. The Admin API key works with the APIs that manage an organization and report on it, including the Admin API and the Compliance API.